**Delete a Vault (Claude API, beta)**

Delete a Vault is the Claude API endpoint that deletes a vault. It is called with the HTTP method `DELETE` on the path `/v1/vaults/{vault_id}`, where `{vault_id}` stands for the ID of the vault being removed. The endpoint is part of the beta API, and its example requests carry this beta header:

```
anthropic-beta: managed-agents-2026-04-01
```

The same header value appears in the examples for the Claude API, Claude Platform on AWS and Google Cloud (Anthropic managed).